Yusuf, an application security lead, finds more vulnerabilities reaching his desk as his company's developers release faster with AI help. He asks whether the problem is peculiar to his employer and how a small team can keep pace.

Andy Fang, co-founder and CTO of DoorDash, said in Anthropic's Office Hours interview with Boris Cherny that a lot more security-related issues were cropping up, and not just at DoorDash but industry-wide. His conclusion was that teams now need to figure out how to get AI to help catch these security issues before code ships to production. He described this as something still to be worked out.

Fang called the situation "kind of like a cat and mouse game." As capabilities and throughput increase, he said, the task is making sure that people are catching up and that AI is used to help streamline the automation.